# Case study: an issuer with nested claims that the server cannot reach

An engineer connects a self-hosted Claude Managed Agents server to an in-house OpenID Connect issuer. Two obstacles appear. The server's network has no route to the issuer, and the issuer's tokens nest the useful values:

```json
{ "employee": { "number": "E4471", "teams": ["agents-dev"] } }
```

**Signing keys.** Ordinarily the server fetches keys from the `issuer_url` host and from the `jwks_uri` host named in the issuer's discovery document, and a network that limits outbound connections has to admit both. The engineer sets `jwks_file` instead. It gives the path of a JSON Web Key Set file, from which the server reads the signing keys without ever contacting the issuer.

**Nested values.** By default the server identifies the caller by `sub` and reads groups from `groups`. A name beginning with `/` in `subject_claim` or `groups_claim` is a JSON Pointer into nested claims, so both values are reachable.

```yaml
auth:
  issuers:
    - name: inhouse
      issuer_url: https://sso.internal.example
      audiences: [managed-agents]
      jwks_file: /etc/cma/inhouse-jwks.json
      subject_claim: /employee/number
      groups_claim: /employee/teams
      roles:
        - group: agents-dev
          role: developer
```

**A side effect.** Agent tokens, which the server signs for its agent identity feature, now lack `actor_sub` and `actor_iss`. The subject claim is neither `sub` nor `oid`, so `stable_subject` applies, and its default of `false` omits those two claims.

The engineer asks the directory team whether an employee number ever changes or passes to another person. Setting `stable_subject: true` confirms that neither happens, and the server does not verify it. The team answers that numbers are sometimes reissued, so the field stays `false`. Had the entry used `sub` or `oid`, the field would not have applied.